"Which parts of our greenhouse agent end up under our key?" asks the lead developer at a commercial nursery. The agent adjusts watering schedules, keeps notes across seasons, and logs in to a sensor vendor with a stored token.

It runs on Claude Managed Agents (beta), whose data is encrypted by customer-managed encryption keys (CMEK) on Claude Platform. That coverage includes agent configurations, environments, webhooks, and sessions with their events. It extends to memory stores (beta), with their memories and memory versions, and to dreams (research preview).

The sensor login is the exception. Vault credential values, such as OAuth tokens and client secrets, stay encrypted with Anthropic's key. They are write-only, so no API response ever returns them. The developer can record the seasonal notes as CMEK-encrypted and the vendor token as held under Anthropic's key.